Permission requests and questions in Claude Desktop Code sessions started appearing within the conversation, not above the message box, on 2026-10-15. Local sessions also gained a pane next to the session that holds side chats, one tab apiece. Both changes shipped in v2.42304.0, which left third-party deployments out for the time being. The command that opens such a side chat is `/btw`.